Canceling a message batch and deleting one are separate operations. A POST to /v1/messages/batches/{message_batch_id}/cancel answers with a `BetaMessageBatch`, while a DELETE on /v1/messages/batches/{message_batch_id} answers with `BetaDeletedMessageBatch`. A GET on that item path reads one batch. On /v1/messages/batches, POST creates a batch and GET lists batches as `SyncPage[BetaMessageBatch]`. The Anthropic Python SDK's beta namespace groups these calls under `client.beta.messages.batches`.

```python
client.beta.messages.batches.cancel(message_batch_id) -> BetaMessageBatch
client.beta.messages.batches.delete(message_batch_id) -> BetaDeletedMessageBatch
client.beta.messages.batches.retrieve(message_batch_id) -> BetaMessageBatch
client.beta.messages.batches.create(**params) -> BetaMessageBatch
client.beta.messages.batches.list(**params) -> SyncPage[BetaMessageBatch]
```